An on-call site reliability engineer gets a late alert from a nightly script: a group that normally has several roles appears to have none. Before waking an administrator, she needs to know whether the roles were really removed or whether the lookup simply came back without them.

The script uses the `anthropic_rbac_group` data source from the Anthropic Terraform provider (`anthropics/anthropic`, public beta), which reads an RBAC (role-based access control) Group. Its `role_ids` attribute lists the RBAC Role IDs attached to the group, and it can look blank in two different ways. An empty list contains no role IDs. A `null` value means that role data was temporarily unavailable, which says nothing about what is attached. The provider's documentation advises retrying to distinguish `null` from an empty list.

She finds `null` in the log, runs the lookup again, and changes the script to retry on `null` before it raises an alert.